Paralegals at a firm that sells a Claude-powered contract review tool now use Claude for their own drafting. Last week the admin gave that staff usage the same safeguards as client traffic, and the security lead wants proof that it worked. So far the proof is a screenshot of a settings screen.

The safeguards are Enterprise Frontier Safeguards (EFS), a beta on Claude Platform, available under the firm's agreement with Anthropic. The staff usage lives in the firm's internal organization, the separate organization that a company serving Claude to customers keeps for its employees' use of Claude. Verification comes last, after creating or linking that organization, waiting for any copy of Legacy zero data retention, and setting up EFS in a new workspace. To verify, the admin follows the "Check your setup" steps in the EFS setup guide.